The internal sheet for a path A line (text specifications, no drawing) in Claude for Manufacturing's quote-build skill begins with a fixed notice. The first line inside its delimiters reads "ROM — rough order of magnitude. Path A: text specs, no drawing. Not a firm quote and not releasable as one." The hours ladder, which ranks the sources of machine hours for each operation, still runs as usual, and every hour is labelled as it normally would be.